Public channels are the default place to work with Claude in Claude Tag. The default matters when a request could reasonably go in more than one place, for example either a DM or a public channel: in that case, choose the public one. DMs and private channels remain right for work that is only yours or only a group's.